When a Claude Messages API call comes back with a 4xx or 5xx HTTP status and error details, processing of the request failed, and that outcome is an error. When it comes back with a message, the request succeeded and generation ended normally for some reason. The response body names that reason in its `stop_reason` field, which belongs to successful responses.